**Is removing a range from my Claude organization's IP allowlist always reversible? I'd just re-add it if something breaks.**

Not in every case. A removed range that is over the allowlist limits can't be put back. Before you drop an entry through the beta IP allowlist Admin API, check it against those limits if there is any chance you will want it again.

Accidental removals count too. Each `POST /v1/organizations/ip_allowlist` replaces the full list, so a range missing from `ip_ranges` is deleted whether or not you meant to delete it. Building the new list from a fresh `GET /v1/organizations/ip_allowlist` response helps you keep such entries in place.